# The contract around `RunCustomTool` in a C# Managed Agents client

Two functions in a Claude Managed Agents client (beta) come from you and not from the C# SDK: one that approves paused calls and one that executes custom tools. The names `Approve` and `RunCustomTool` are only examples. Both take the tool's name and its input:

```csharp
bool Approve(string name, IReadOnlyDictionary<string, JsonElement> input);
string RunCustomTool(string name, IReadOnlyDictionary<string, JsonElement> input);
```

`RunCustomTool` can return text, return nothing useful, or throw. A wrapper turns all three outcomes into a result event:

```csharp
Task Run(BetaManagedAgentsAgentCustomToolUseEvent call)
{
    string text;
    bool failed = false;
    try { text = RunCustomTool(call.Name, call.Input); }
    catch (Exception ex) { (text, failed) = ($"{call.Name} failed: {ex.Message}", true); }
    var result = new BetaManagedAgentsUserCustomToolResultEventParams
    {
        CustomToolUseID = call.ID,
        Content = [new BetaManagedAgentsTextBlock { Text = string.IsNullOrEmpty(text) ? "(no output)" : text }],
        IsError = failed,
    };
    return client.Beta.Sessions.Events.Send(session.ID, new() { Events = [result] });
}
```

- **Text.** The output travels in `Content` as a `BetaManagedAgentsTextBlock`.
- **Null or empty.** The placeholder "(no output)" takes its place.
- **Exception.** The wrapper catches it and still replies, with `IsError` set to true. The agent reads the failure text, which here names the tool and repeats the exception's message.

`CustomToolUseID` ties the result to the call that it answers. The send itself has nothing specific to results: `Send` accepts `BetaManagedAgentsEventParams` values from `Anthropic.Models.Beta.Sessions.Events`, and user messages and tool confirmations use the same method.